**List Bundles (Claude API, Claude Tag, beta)**

List Bundles is a method in the beta organization API for Claude Tag, which is part of the Claude API. It retrieves the Claude Tag Bundles that belong to an organization. The method uses the HTTP verb GET, and its path is:

```
GET /v1/organizations/claude_tag/bundles
```

Results arrive one page at a time as `BetaClaudeTagBundle` objects, the type that represents a Bundle in the API. The listing leaves out any Bundle that Claude Tag manages for itself.